**New to this. Am I right that the oncall-kit weather routine can post even when its mood hasn't changed?**

Correct. Besides changes in mood (the health label such as `partly_cloudy`), the fictional `weather-week.md` example in anthropics/oncall-kit shows posts for incident events and for a check-in. On Tue 15:10 the weather routine posts with the trigger "incident opened" after INC-371, a card-declines incident, is declared. The resolution and the check-in appear later in the week:

```
Thu 16:40  POSTED · trigger: "INC-371 resolved (still partly_cloudy:
           checkout p95 backlog draining)"
Fri 09:00  POSTED · trigger: "4h check-in" — last post would mislead a
           fresh reader (dominant cause changed)
```

The "4h check-in" post fires because the dominant cause has changed and the previous post would mislead someone reading fresh.